# Decision Guide: Ranking and Answer Format in the Enterprise-Search `search` Skill

The `search` skill in Anthropic's enterprise-search plugin (repository anthropics/knowledge-work-plugins) instructs Claude to search several connected tools and return a synthesized answer, not a raw list of hits. The kind of question determines both the ranking and the layout.

Four factors govern ranking: relevance (fit with the query's intent), freshness, authority and completeness (results carrying more context rank higher).

**If the question is factual,** authority runs from official docs, to wikis, to chat messages, in that order. The response is a direct answer followed by a Sources list.

**If the question concerns a decision,** the same direct-answer format applies. Freshness matters here, because the skill ranks more recent results higher for decision and status queries.

**If the question is "what did we discuss",** the authority order flips and conversations outrank docs.

**If the question is exploratory,** as in "what do we know about X", Claude is to combine information from all sources into a summary, then give per-source counts and the key sources. Placeholders such as `~~chat` stand for the connected tool of that type:

```
[Synthesized summary combining information from all sources]

Found across:
- ~~chat: X relevant messages in Y channels
- ~~email: X relevant threads
- ~~cloud storage: X related documents
- [Other sources as applicable]

Key sources:
- [Most important source with link/reference]
- [Second most important source]
```

**If the user is looking for one specific thing,** the item leads, with a direct reference, and related material follows:

```
[The thing they're looking for, with direct reference]

Also found:
- [Related items from other sources]
```